On a Mac running Homebrew Python, or in any other externally managed Python environment, work inside a virtual environment before installing the Python SDK with its beta client for Claude Platform on AWS. Run `python3 -m venv .venv && source .venv/bin/activate` first and `pip install -U "anthropic[aws]"` second. Skipping the first command can make the install fail with the PEP 668 error `externally-managed-environment`.